A financial adviser has several clients who hold Salesforce shares, and she expects calls around the third-quarter report. She would like to know beforehand what analysts expect and which topics deserve attention.

The S&P Global plugin for Claude gives this very case as its example of previewing earnings before they are released:

"Prep me for Salesforce's Q3 earnings"

The plugin's listing says the output is a research report with four areas of coverage: recent performance, the competitor landscape, consensus estimates, and key themes to watch. The material is sourced from S&P Capital IQ. Consensus estimates address her question about expectations, and the themes tell her what to listen for once results come out. After adding the plugin from the Claude Marketplace, she types the prompt, which needs only the company's name and the quarter.